Claude Haiku 5.5 pricing in Anthropic's content moderation estimate is $0.10 per MTok (million tokens) of input and $0.50 per MTok of output. For a social media platform that handles 1 billion posts of 100 characters each month, the arithmetic runs as follows:

- Input: 28,600 MTok × $0.10/MTok = $2,860 USD
- Output: 1,500 MTok × $0.50/MTok = $750 USD
- Monthly total: $3,610 USD

The total is an estimate derived from the batch processing prompt, and actual costs might differ from it.